# Review comments on a team runbook for Claude Code background sessions

The draft under review describes agent view, the research-preview screen in Claude Code that lists background sessions:

```text
1. cd ~/work and run `claude agents`.
2. Type @ and pick any project under ~/work.
3. This is the only way to choose where a session runs.
4. Never /bg a conversation whose name is already on the list.
```

**Step 2 overpromises.** The directories offered after `@` come from three places. They are git repositories exactly one level below the launch directory, directories that already have a session in the list, and registered worktrees of the launch repository that sit inside its tree, labeled by checked-out branch (those under `.claude/worktrees/`, for instance). Our `~/work/clients/shop` is two levels down, so it appears only once it has a session. `~/work/mobile app` has a space in its name and isn't listed.

**Step 3 is wrong.** Mentioning `@<repo>` from a parent directory is one route of several. You can also open `claude agents` directly in the target, because new sessions run where the view was opened. The shell works too:

```bash
cd "$HOME/work/mobile app"
claude --bg "review the login screen changes"
```

**Step 4 guards against a problem that doesn't exist.** `/bg` moves the current conversation into a background session. If a different background session already carries that name, the existing row keeps it and the new row is numbered, as in `my-session (2)`. Replace the step with: "Select the numbered row in agent view and press `Ctrl+R` to give it a clearer name."